**Q: Suppose Claude Tag blames the wrong deploy in its write-up of an alert, and I spot the mistake, but I'm not the one on call. Can I set it straight, or does only the person who configured it get to do that?**

You can correct it yourself. Anyone on the team can answer, correct or steer Claude Tag by replying in the alert's thread, which is where Claude posts what broke, why and its proposed fix. Write your correction as a reply in that thread. Approving a rollback is different: in the on-call workflow, Claude runs the rollback only after the on-call engineer approves it in the thread.